**`unsupported_region` (HTTP 400)**

`unsupported_region` means that the value sent in `provider_config.region` is not a region where External Storage is available. The Claude API's Create External Storage endpoint, `POST /v1/organizations/external_storage`, returns it with HTTP status 400 as the value of `error.details.error_code`. That endpoint is in beta, requires `efs-2026-10-01` in the `anthropic-beta` header, and registers an Amazon S3 or Google Cloud Storage bucket from the organization's own cloud account. Both provider types carry a `region` field in `provider_config`.